# Review of a split-domain deployment plan

The plan under review routes northwind.com through Okta and Microsoft Entra using split domains, which let one verified domain sign in to Claude through several identity providers (SSO applications). Split domains are in beta for parent organizations enrolled in centralized management, on Enterprise plans and Claude Platform. Both identity providers are set to "Only people in its SCIM directory". Four assumptions need correcting.

**"Every user will see a chooser."** Only people offered two or more of the domain's identity providers see "Choose your identity provider", with one button per name, after entering their email address on claude.ai, platform.claude.com or admin.claude.com. Anyone offered just one is sent directly to it.

**"The apps need separate instructions for that choice."** Claude Desktop and Claude Mobile show the same choice as the websites.

**"One-click sign-in on managed computers respects directory membership."** Claude Desktop's one-click sign-in, set through the `loginSsoOrgDomain` device management (MDM) setting, doesn't check the SCIM directory. A person whom the directory doesn't list can reach the identity provider that way, or from its tile in the identity provider's app dashboard, even though it's absent from their options after entering an email address. They're refused after signing in, on a page reading "Access managed by your organization". If the plan needs a setting that names one identity provider, the request goes to the account team.

**"A new subsidiary can join later with just-in-time (JIT) provisioning."** While a domain has more than one identity provider, an organization can't join the parent with JIT on, and organizations already under the parent can't switch to JIT.